**Q: We run Claude Code through Amazon Bedrock with application inference profiles. Does the VS Code model menu still show the whole ARN for each one?**

Not in the extension's new look as of Claude Code 2.1.334. That release improved the model menu on Bedrock so that an application inference profile ARN appears as a model family or as a short ID instead of the full string. The complete ARN is still available: it is shown in the tooltip. The improvement is specific to the new look of the Claude Code VS Code extension, so that is the interface where you will see the shorter labels.